PROVEN, PARTLY PROVEN or NOT PROVEN: each module checked by Anthropic's code-modernization plugin ends up with one of these three results and only one. The result comes from a script, which parses the relevant files on its own and computes the outcome from them. The command in version 1.0.0 that issues these module-by-module verdicts is `modernize-verify`.